**A colleague's install line doesn't work on your machine**

An install line such as `/plugin install <plugin>@<name>` carries only the name of a marketplace (the catalog holding the plugin), not its location. For names that don't begin with `claudeai-`, Claude Code can't resolve the name alone, since it has no index of marketplace names. You need the GitHub `owner/repo`, git URL, or path from whoever shared the line. Add it with `/plugin marketplace add <source>`, review the plugin first because the marketplace is third-party, and rerun the line. Until the marketplace is added, Claude Code answers `Marketplace "<name>" not found`.